**Q: My system prompt is a plain string and never changes. Where would a cache marker even go on a string?**

To mark it explicitly in the Claude API TypeScript SDK, switch `system` to its array form, a list of text blocks, and put `cache_control` on the block:

```typescript
const response = await client.messages.create({
  model: "claude-opus-5-6",
  max_tokens: 16000,
  system: [
    { type: "text", text: STABLE_SYSTEM, cache_control: { type: "ephemeral" } },
  ],
  messages: [{ role: "user", content: "How do I read a JSON file?" }],
});
```

`STABLE_SYSTEM` holds your unchanging prompt text, and the `{ type: "ephemeral" }` marker makes that block cacheable. The string form remains valid for simple prompts, such as `system: "You are a helpful coding assistant. Always provide examples in Python."`.